`~~procurement` is the placeholder for the procurement category in the Operations plugin of Anthropic's knowledge-work-plugins repository. It differs from the plugin's other seven connector categories in having no included MCP server. The connector table leaves that column empty and instead lists Coupa, SAP Ariba and Zip as options that a user can connect.